`/discord:configure` stores the bot token for the Claude Code Discord channel, a research preview plugin that pushes Discord messages into a running session. After installing the plugin, run it in Claude Code with the token you copied from the Discord Developer Portal:

```
/discord:configure <token>
```

It writes the token to `~/.claude/channels/discord/.env`. You can instead set `DISCORD_BOT_TOKEN` in your shell environment before launching Claude Code.